A logistics company extracts shipment details from emails and needs Claude's replies to follow a fixed JSON shape. One customer runs on AWS, another on Google Cloud, and a third uses Microsoft Foundry. The developer is considering a home-made format checker for each deployment, on the assumption that schema support exists only on Anthropic's own API.

Structured outputs, the Claude feature that makes output follow a JSON schema, is stable on all of these platforms:

- Claude API
- Amazon Bedrock, including `bedrock-runtime`
- Claude Platform on AWS
- Claude Models on Google Cloud, both Anthropic managed and Google managed
- Microsoft Foundry

So the team can plan on the feature for each customer's cloud. It still needs a supported model, such as `claude-opus-5-6`, `claude-sonnet-5-6` or `claude-haiku-5-5`.